**Allowing one extra address without cutting off private-range servers**

Picture a Claude Enterprise MCP tunnel whose servers all have RFC 1918 private addresses, which the proxy permits by default. A new MCP server falls outside those ranges. Listing only the newcomer's range would discard the default and leave the older servers' ranges out. The correct list contains the narrowest range covering the new address plus every range the other servers use, and it is written in the proxy setting `upstream.allowed_ips`.